An entry in `mcp.allowed_hostnames`, the allowlist of Model Context Protocol (MCP) hosts in the settings file of self-hosted Claude Managed Agents, can include a port. Add one when the host runs other services besides the MCP server. An entry with no port lets anyone who can save an agent point that agent at any port on the host.

```yaml
mcp:
  allowed_hostnames:
    - mcp.example.com:443
```